**Why the example plugin's `expenses` server fails to connect**

If you load the example `expense-reports` plugin in Claude Code and Claude says it can't reach the server while the skill calls its tools, the cause is the URL. The plugin's MCP connector, named `expenses`, points at `mcp.example.com`, a placeholder where no server exists, so a failed status is expected. Replace the URL with your own server's, or leave `.mcp.json` out. To check whether a plugin's server is connected during a session, run `/mcp`.